The five decision rules of a measured latency search are fixed before any comparison among speed changes to a Claude workload. Rule 1 names the wait and its percentile. Rule 2 states what clears the quality bar, with its number. Rule 3 is the cost limit per task. Rule 4 defines what counts as a difference in seconds. Rule 5 says how a tie is settled. The search itself is a staged comparison of many changes on an eval, and these rules decide how its results are read.